Attached files are left out of a shared Claude chat snapshot, the view of a conversation that opens from its shared link. When a chat containing an attached file is shared, the file itself is not included and remains private. The conversation and Claude's responses, however, are visible to anyone with the link. Whatever the messages or responses say about the file is part of that visible conversation.